**I break out of my Claude Managed Agents stream loop as soon as the session goes idle. Sometimes the job is left unfinished. What am I getting wrong?**

Idle doesn't always mean done. A `session.status_idle` event carries a `stop_reason`, and when `event.stop_reason.type` is `requires_action`, the session is waiting on your client. The loop has to keep streaming in that case. Break on idle only for other stop reasons, and always break on `session.status_terminated`. In the Python SDK:

```python
with client.beta.sessions.events.stream(
    session_id=session.id,
) as stream:
    for event in stream:
        if event.type == "session.status_idle":
            if event.stop_reason.type != "requires_action":
                break
        elif event.type == "session.status_terminated":
            break
```

Add branches for messages and paused tool calls to the same loop.